# Code review: telemetry settings for a TypeScript triage agent

A teammate added a second Claude Agent SDK agent that exports OpenTelemetry data to the team's shared collector. Each run is brief. The exporter variables are set in the container's environment, and the submitted options were:

```typescript
const options = {
  env: {
    OTEL_RESOURCE_ATTRIBUTES: "deployment.environment=production",
  },
};
```

**Comment 1: spread the environment.** In TypeScript, `env` replaces the inherited environment entirely. As written, the Claude Code CLI subprocess loses `PATH`, `ANTHROPIC_API_KEY` and the container's exporter variables. Put `...process.env` first.

**Comment 2: name the service.** With no override, the CLI reports `service.name` as `claude-code`, so both agents would arrive under one name. Set `OTEL_SERVICE_NAME`, and add a version to `OTEL_RESOURCE_ATTRIBUTES`, so that the backend can filter by agent. Both values become resource attributes on each span, metric and event that this agent emits.

**Comment 3: shorten the intervals.** The CLI exports in batches. Left at their defaults, metrics go out every 60 seconds, and traces and logs go out every 5 seconds. For a short task, lower all three so the collector receives data before the run ends.

The revised version:

```typescript
const options = {
  env: {
    ...process.env,
    OTEL_SERVICE_NAME: "support-triage-agent",
    OTEL_RESOURCE_ATTRIBUTES:
      "service.version=1.4.0,deployment.environment=production",
    OTEL_METRIC_EXPORT_INTERVAL: "1000",
    OTEL_LOGS_EXPORT_INTERVAL: "1000",
    OTEL_TRACES_EXPORT_INTERVAL: "1000",
  },
};
```

A Python port would pass the same variables in `ClaudeAgentOptions(env={...})`. No spread is needed there, since Python merges `env` on top of the inherited environment.